The Retrieve API Key endpoint in Anthropic's Admin API (`GET /v1/organizations/api_keys/{api_key_id}`, which requires an Admin API key) never returns the secret value of the key it describes. Its example 200 response includes only an abbreviated form of the key, in the `partial_key_hint` field of the `APIKey` object. That field shows a few leading and trailing characters separated by an ellipsis:

```json
"partial_key_hint": "sk-ant-api03-R2D...igAA"
```